**Why Claude Desktop asks for an MCP server sign-in at every start**

A user who must sign in to a managed MCP server each time Claude Desktop starts may have tokens that are held only in memory. From version 20.10192.0, this happens on a Linux device that has no unlocked keyring. From version 20.12914.0, it also happens on Windows for as long as secure storage is unavailable, and on a Mac where the keychain can't be opened. Normally the tokens are saved on the device and renewed in the background ahead of expiry, with encryption supplied by the operating system's secure storage.